REVIEW.md in anthropics/terraform-provider-anthropic requires each breaking-change finding to say whether CI's `breaking-changes` job caught the break. That job, `tools/tfcompat`, has Terraform validate, plan and plan to destroy the same configurations and state under the base and the head, and it fails on anything the head treats worse. If the job did not catch the break, the fix is not complete until `tools/tfcompat` catches it too.